**Q: Which sampling parameters can share a request in the Claude API? I keep guessing at pairs.**

Only one pairing is forbidden outright: `temperature` with `top_p`. A request that contains both returns a 400 error on Claude 4.7 and later models, Claude Mythos Preview, Opus 4.6, Sonnet 4.6, Opus 4.5 and Haiku 4.5. The values don't matter, and even the defaults fail when both fields are present.

`top_k` can go with either one, wherever it's accepted. On API version `2023-06-01`, that means Claude Opus 4.6, Sonnet 4.6, Opus 4.5 and Haiku 4.5 with thinking off. For those four models, `temperature` plus `top_k` is valid, and so is `top_p` plus `top_k`. API version `2026-10-21` accepts none of these parameters.